**Decision guide: should your app use the Files API?**

The Files API stores files for the Claude API. Your app uploads a file once, receives a short file ID, and sends that ID instead of the file in later requests. The questions below help decide whether it addresses your problem.

**Does the same file go out in many requests while only the question changes?** This is the case the Files API fits. A support app that sends a long product manual as base64 with every customer question is one example. An internal app that attaches the employee handbook PDF to questions like "How many vacation days do I get?" is another.

**Are large requests the trouble?** Then a file ID helps. Replacing a long PDF with a short ID keeps each request small. A small request reaches the API faster and stays under the API's limit on request size.

**Is the goal a lower bill for input tokens?** A file ID does not achieve that. Only what your app transmits gets shorter. The API still gives Claude the complete file for every request, and the file is counted as input tokens each time.

For the product manual app, switching from base64 to a file ID has these effects:

| Aspect | After switching to a file ID |
|---|---|
| What the app sends | A short ID in place of the manual |
| Request size | Smaller |
| Time for the request to reach the API | Shorter |
| What Claude receives | The whole manual, as before |
| Input tokens for the manual | Counted in every request, as before |